A freelance backend developer opened two terminals in the same project folder and started Claude Code in both. He asked one to add logging and the other to investigate a failing test. Twenty minutes later, `main.py` held a mix of both sets of edits and no longer ran.

This is a file conflict, the main problem with running Claude Code instances in parallel. Each instance isn't aware of what the others are doing, so two of them may modify the same files at the same time. The result can be conflicting or invalid code.

Giving every instance its own separate workspace solves it. With a project managed by Git, he can create a Git worktree, a complete copy of the project in its own directory, for each task and run one Claude Code instance in each.